Enterprise-managed auth is a Claude feature that lets admins provision Model Context Protocol (MCP) connectors for their whole organization through their identity provider (IdP). An admin authorizes a connector once. Users then inherit access through the IdP groups they already belong to, and the connector is connected on first login. For the end user, the setup is zero-touch. Anthropic shipped it in 2026.